# Exercises: reading Claude Tag domain entries with the Python SDK

These exercises cover domain entries, the allow and block rules for hosts in a Claude Tag Bundle. The Claude Tag API is in beta, for Claude Enterprise organizations only. All of them refer to this script:

```python
import anthropic

client = anthropic.Anthropic()
bundle = "capp_011CZkZjLP1cWxj5EtMmdgbq"

for domain in client.beta.organization.claude_tag.bundles.domains.list(bundle):
    print(domain.id, domain.match.hosts)

one = client.beta.organization.claude_tag.bundles.domains.retrieve(
    "apr_01Tk7mWb4XcQ9dF2yLs8Vn3e",
    bundle_id=bundle,
)
print(one.match.hosts)
```

**1. What key does the script need?**
Beyond the Claude Tag API prerequisites, it needs an Enterprise Admin API key in `ANTHROPIC_API_KEY` with `read:claude_tag`. Changing entries would call for `write:claude_tag`.

**2. How do the two calls take the Bundle's `capp_` ID?**
`list` takes it positionally. `retrieve` puts the entry's `apr_` ID in that position and receives the Bundle ID as the `bundle_id` keyword.

**3. Does the loop stop after the first page?**
No. The list is paginated, newest entry first, and iteration fetches more pages automatically.

**4. An entry appears that no script created. Where could it come from?**
It could have been added in claude.ai. Some such entries can be read-only, and the API can't update or delete those.

**5. Is the output every host that the Bundle allows?**
No. Hosts allowed by credentials are left out, so read the Bundle's credentials as well.

**6. An allow entry was created with hosts only. What did its creation response hold?**
A `bundle_domain` object with `id`, `bundle_id`, `match`, `action`, `read_only`, `created_at`, and `updated_at`. Inside `match`, next to `hosts`, `ports` was `[443]`, `methods` was `["GET", "HEAD", "OPTIONS"]`, and `path_patterns` and `condition` were null.

**7. Do the printed entries apply in every channel?**
They apply where the Bundle is attached, so attach it to each channel or workspace that should use them.